The view that AI ought to support government workers and not replace their work appears in an unattributed statement about California. Its speaker wants AI to help workers move faster, solve problems more effectively, and produce better results for Californians, with Anthropic's technology used in a responsible and transparent way. The statement is one of the testimonials on Anthropic's Claude for government page.